**Questions and answers: investigation transcripts in CLUE**

*What is CLUE?*
CLUE stands for Claude Looks Up Evidence. Anthropic's Detection Platform Engineering team built it as a detection and response platform where Claude enriches, triages and investigates security alerts using tools connected to Anthropic's internal systems.

*Can a person check how Claude reached a conclusion?*
Yes. Each investigation has a transcript, and it can be audited for exactly what Claude examined and how it arrived at its conclusions.

*Why does that matter for measurement?*
Anthropic says accuracy is harder to quantify than speed, and that the transcripts help. The team reviews CLUE's dispositions, the verdicts it assigns to alerts, and tracks disagreements. At the time of Anthropic's account, the feedback loops for learning how often Claude catches what analysts would have missed, and the reverse, were still under construction.

*Will one alert always be investigated the same way?*
No. The same alert might be investigated differently on different days. Anthropic says traditional security tooling regards such inconsistency as a bug, whereas CLUE treats this non-determinism as a feature, because a second path sometimes finds something the first missed.

*Are transcripts used for anything besides audits?*
The team keeps every one of them, and the collection is becoming a knowledge base. Claude can query it for patterns in how earlier investigations unfolded. Anthropic says that over time CLUE develops an organizational memory that no human analyst could maintain.